**Q: My Claude apps gateway exits right at startup and the error points at a `groups` field. What is it checking?**

Each time it boots, the Claude apps gateway inspects two things in `gateway.yaml`: the `match` block of every managed policy, and the `admin_groups` list. It stops, and names the field in its error, when it finds any of these:

* a `groups` list with nothing in it
* a blank entry inside `groups` or inside `admin_groups`
* an `email_domain` that is empty

Open the field the error names and give it a real value, for example `match: { groups: [opus-users] }`. If you meant the policy to be the catch-all, write `match: {}` instead. Gateways before v2.1.232 started with these values, so an older file can fail after an upgrade.